"Getting started" is the opening section of "AI Capabilities and Limitations", a 13-lesson course on Claude Academy. It contains three lessons, listed in this order: "Intro to AI Capabilities and Limitations", "What We Mean by AI" and "How AI Gets Its Character". Once these three are done, the course moves on to its first core topic section, Next Token Prediction.